# The structure of a Messages usage report

The legacy Usage and Cost API reports Messages API usage through `GET /v1/organizations/usage_report/messages`, an endpoint named Get Messages Usage Report. (Its replacement for new work is `GET /v1/organizations/analytics/usage` in the Usage and Cost Analytics API.) A successful response has three layers.

The outer layer is an object with three fields. Usage lives in the array `data`. The boolean `has_more` and the cursor `next_page` describe paging, and the cursor is `null` whenever `has_more` is false.

The middle layer is the time bucket, one interval of the report. Every bucket has a `starting_at`, which is inclusive, an `ending_at`, which is exclusive, and a `results` array. A one-day bucket lines up with midnight UTC, as in a bucket that runs from `2025-08-01T00:00:00Z` to `2025-08-02T00:00:00Z`. An interval with no usage still gets a bucket, with an empty `results` list.

The inner layer is the usage item, an entry in `results`. Four fields count tokens:

- `uncached_input_tokens` holds the uncached input tokens processed.
- `cache_read_input_tokens` holds the input tokens read from the cache.
- `cache_creation` holds the input tokens for cache creation.
- `output_tokens` holds the tokens generated.

Three of these are plain numbers, but `cache_creation` is an object that divides its count in two:

```json
"cache_creation": {
  "ephemeral_1h_input_tokens": 0,
  "ephemeral_5m_input_tokens": 0
}
```

Server-side tool usage is reported apart from tokens, in `server_tool_use`, whose `web_search_requests` field gives the number of web search requests made.